**Placeholder connectors in Claude Code plugins**

A plugin can ship an entry for a remote MCP (Model Context Protocol) connector that the user sets up later by leaving the entry's `url` empty. Claude Code skips connecting to it and does not flag an error or a setup issue. Opening the server's detail view in `/mcp` shows `No URL configured for this server`, and setting the `url` is what makes it connect. Until then, `claude mcp list`, the `/mcp` panel, and the `/plugin` manager all label the server `not configured`.